**`advisor_20260301` definition with an output cap (Python)**

An `advisor_20260301` entry in `tools` adds the beta advisor tool to a Claude Messages API request, letting the executor model ask a stronger model for guidance. Adding `max_tokens` to that entry caps what the advisor produces. This Python definition names Claude Opus 5.6 as the advisor:

```python
tools = [
    {
        "type": "advisor_20260301",
        "name": "advisor",
        "model": "claude-opus-5-6",
        "max_tokens": 2048,
    }
]
```

The smallest accepted value is 1024. A value higher than the advisor model's own output cap makes the API return a 400 error.